A developer who creates a Zoom meeting programmatically needs a link for attendees, a link for the host and an identifier for the meeting itself. Creating the meeting through the Zoom REST API typically supplies all three, as `join_url`, `start_url` and `id` respectively, with `id` being the meeting number. This account comes from the REST API skill of the partner-built Zoom plugin for Claude, on its concept page "Meeting URLs vs Meeting SDK Joining".